Claude Tag's Bundle endpoints list, get, update, attach, and detach Bundles, the named sets of access that Claude uses in Slack channels and workspaces. They belong to the Claude Tag API, which is in beta and available to Claude Enterprise organizations only. Their use is bounded by attachment rules, by text rules, and by the existence of Bundles that the API can't change. A Bundle change also records events in the Claude Tag Activity Feed.